**Browser sign-in succeeds, but Claude Code keeps no gateway credential**

Claude Code pins the fingerprint of a Claude apps gateway's TLS certificate. If the first request following the browser step of `/login` meets a certificate with a different fingerprint, Claude Code retains no credential for the gateway and the session ends. Operators should look for gateway replicas that share an address while serving separate certificates, or for TLS interception somewhere between the developer and the gateway, since those are the usual culprits. The developer sees this failure as `Cloud gateway sign-in was not completed`, along with a TLS certificate mismatch.